Lucas is a student building a classroom attendance tool, and he is unsure what should happen first when his program starts listening to Zoom, and what should wait until the link is established.

The `connect()` method of `ZoomWebSocketClient`, the example class in the partner-built Zoom plugin's WebSocket connection reference (Anthropic's knowledge-work-plugins repository), shows the order. It fetches an access token first, because the token is part of the URL, and then opens the socket:

```javascript
await this.getAccessToken();

const url = `wss://ws.zoom.us/ws?subscriptionId=${this.config.subscriptionId}&access_token=${this.accessToken}`;

this.ws = new WebSocket(url);

this.ws.on('open', () => {
  console.log('WebSocket connected');
  this.reconnectAttempts = 0;
  this.startPing();
  this.scheduleTokenRefresh();
});
```

Three things wait for the `open` event. The `reconnectAttempts` counter returns to 0, `startPing()` begins the keep-alive interval, and `scheduleTokenRefresh()` sets a timer to renew the token before it expires.